**Q: After Claude produces a couple dozen chart images with Anthropic's initiating-coverage skill, is there anything that tells me which file is which?**

There is a chart index. Step 5 of Task 4 (Chart Generation) in the initiating-coverage skill, part of the equity-research plugin in Anthropic's financial-services repository, tells Claude to create a text file documenting all the charts. It comes after the steps for the mandatory, remaining required and optional charts. The skill's sample function, `create_chart_index()`, lists each chart as a file name followed by a description and flags the mandatory ones, as in these two entries:

```python
"chart_31_peer_multiples_comparison.png - Peer Multiples Comparison",
"chart_32_valuation_football_field.png - Valuation Football Field [MANDATORY]",
```